**Billed for thinking about content that changed**

Paying for stale reasoning is possible on four Claude models. Imagine a developer who edits an early message in a Claude Opus 5.5 conversation, sends the later thinking blocks back, and leaves `prefix_mismatch_behavior` unset. Those blocks fail the prefix check because what preceded them is different now. The API may return a 400 error. It may instead return no error, pass the blocks to the model, and charge for them. Claude Haiku 5.5, Claude Sonnet 5.5, and Claude Fable 5.1 share this pattern, labeled "Possible 400 error."